**`maxEffort` in `inferenceModels` entries (Claude Desktop)**

`maxEffort` caps the effort level for one model in Claude Desktop's `inferenceModels` configuration. Added in v2.110.0 (2026-09-15), it takes `low`, `medium`, `high`, `xhigh` or `max`. Effort levels above the cap are hidden for that model in Chat, Cowork and Code and are never requested, and Code sessions are held to it. A value that the app doesn't recognize caps the model at `low`. The limit holds only on devices running v2.110.0 or later, because earlier releases ignore `maxEffort` and go on offering every effort level.